# How to remove a Claude API user profile when a customer closes their account

Suppose an end customer of your application closes their account, and the user profile that goes with it has the ID `uprof_011CZkZCu8hGbp5mYRQgUmz9`. The Claude API's Delete User Profile endpoint is intended for cases like this one. The steps below use curl against `api.anthropic.com`.

**Step 1: Stop sending the ID.** Change your application so that it no longer sends this profile's ID. Do this before the delete, not after it.

**Step 2: Send the delete request.** Put the ID in `USER_PROFILE_ID` and your API key in `ANTHROPIC_API_KEY`. The key travels as a bearer token in the `Authorization` header.

```bash
USER_PROFILE_ID=uprof_011CZkZCu8hGbp5mYRQgUmz9

curl https://api.anthropic.com/v1/user_profiles/$USER_PROFILE_ID \
    -X DELETE \
    -H 'anthropic-version: 2026-10-21' \
    -H "Authorization: Bearer $ANTHROPIC_API_KEY"
```

**Step 3: Read the response.** A successful call returns status 200 with this body:

```json
{
  "id": "uprof_011CZkZCu8hGbp5mYRQgUmz9",
  "type": "user_profile_deleted",
  "user_profile_id": "uprof_011CZkZCu8hGbp5mYRQgUmz9"
}
```

The body is a `DeletedUserProfile` object. Its `type` field is the object type and has only one possible value, `"user_profile_deleted"`. The `user_profile_id` field repeats the ID of the profile that was deleted, so you can compare it with the one you sent. The `id` field shows the same value but is deprecated.